Sales trainers and their trainees share one desktop app at a furniture company. Trainers open the Zoom session, trainees enter it, and the in-house programmer has been sending both groups through identical input handling. He asks whether the two roles need separate treatment.

The Join Meeting Pattern for the Electron Meeting SDK, included in the partner-built Zoom plugin in Anthropic's knowledge-work-plugins repository, addresses this among its operational checks: "Normalize role-specific fields for attendee vs host start flows." The pattern's flow calls a join/start meeting API, and the check distinguishes two paths through it, one for an attendee and one for a host starting the meeting. In his app, trainees follow the attendee flow and trainers follow the host start flow, so he should normalize the role-specific fields according to which flow the user is in.